**Q: Which product names show up when grouping Enterprise usage by product?**

With `group_by[]=product`, the `product` field in rows from `GET /v1/organizations/analytics/usage_report` names the surface that produced the usage. Values include `chat`, `claude_code`, `cowork`, `office_agent`, `claude_in_chrome`, `claude_design`, `claude-tag`, `chat_cowork_unified`, `claude_meetings`, `science` and `cc_security_autopatch`. Note the hyphen in `claude-tag`, which is Claude Tag, the Claude product in Slack. `cc_security_autopatch` is work that Claude Security runs for the organization.

Some usage has no known surface. The field can be null on grouped rows whose usage can't be attributed, and some unattributed usage is reported as "other". This is a legacy Claude Enterprise endpoint that requires an API key with the `read:analytics` scope; new integrations should use `GET /v1/organizations/analytics/usage`.